`claude-haiku-5-5` is the Claude API identifier for Claude Haiku 5.5, which Anthropic released on October 7, 2026. The model's lifecycle status is Active (latest). It is built for high-volume, latency-sensitive work such as classification, extraction, routing, and subagent tasks, and it offers a 1M token context window with up to 128K output tokens on the synchronous Messages API. Anthropic's Model deprecations page tracks lifecycle status for this model and for every other Claude model.